A request that succeeded on Claude Fable 5.2 can't have used forced `tool_choice` or `thinking.type: "enabled"`, because that model returns 400 for each, as do Claude Fable 5.1 and Claude Mythos 5.2 and 5.1. Repeating the request to refresh its prompt cache entry therefore leaves a shorter list of possible conflicts: streaming (`stream: true`), structured outputs, and submission through Batches. These come from the rules for cache pre-warming, which apply equally to the `max_tokens: 0` setting that turns the repeat into a keep-alive on the Claude API.